# Troubleshooting: a 400 error after changing tools in a Claude API conversation

**Symptom.** A multi-turn conversation runs on a Claude model with preserved thinking. You change the request between turns, send the earlier thinking blocks back, and receive a 400 error.

**Likely cause.** On models with preserved thinking, an edit to the tools, the system prompt or an earlier message invalidates the thinking blocks that come after the edit. Rewording a tool definition is one example, and adding the web search tool is another. A request that includes the invalidated blocks can be rejected.

**Fix.** Make the change to tools or instructions by appending a message, and leave the earlier content as it was.

**What you can rule out.** Losing the prompt cache, which is the stored request prefix, is a separate matter from invalidating thinking blocks. Two kinds of change can cost cache hits while the thinking blocks stay valid:

- A new `tool_choice` value leaves thinking blocks valid. The Java and PHP SDKs name the parameter `toolChoice`, and the C# and Go SDKs name it `ToolChoice`.
- A new effort level also leaves them valid. Changing `output_config.effort` can still invalidate the messages cache, and on some models the tool and system caches. Passing the default explicitly counts as omitting it.

**Related symptom: cache misses.** If the trouble is reprocessed input, look at thinking parameters too. Any change to them invalidates the messages cache. On models that render the thinking configuration ahead of the tools and system prompt, those two caches are invalidated as well.